The Revenue by Geography template in Task 2 of the initiating-coverage skill, from the equity-research plugin in Anthropic's financial-services repository, has four regions: North America, Europe, Asia-Pacific and Rest of World. Each ends with a regional total, % of total and year-over-year (YoY) growth %. The first two regions have these rows, shown without the year columns:

```
North America
  United States
  Canada
  Mexico
  NA Total
  % of Total
  YoY Growth %

Europe
  UK
  Germany
  France
  Other Europe
  Europe Total
  % of Total
  YoY Growth %
```

Asia-Pacific and Rest of World are marked "[Similar structure]".